**Q: Our finance team wants a Zoom Team Chat bot that talks to our back-office system and pushes timed alerts. Which of Zoom's samples comes closest?**

The nearest match is zoom-erp-chatbot-sample (github.com/zoom/zoom-erp-chatbot-sample). According to the Zoom plugin's Team Chat samples reference, it is an Enterprise Resource Planning (ERP) integration with scheduled alerts. Four features are listed for it: Oracle ERP API integration, notifications scheduled with cron, approval workflows, and threaded conversations. The reference recommends it for enterprise integrations and workflows, and marks this Node.js sample as advanced in complexity. Note that the ERP system it integrates with is Oracle's.